**How regulatory changes get flagged for a gap-check**

A regulatory change that arrives through the feeds is flagged for a gap-check on one condition: it has to match something in the user's library of internal policies. Watching the feeds and raising that flag is the job of an agent rather than a slash command. In the regulatory-legal plugin from Anthropic's claude-for-legal repository, that agent is called `reg-change-monitor`.